**"Signal per token" came up in our planning meeting. What does it mean when selecting an eval to optimize against?**

It is the criterion for choosing which eval, or which slice of one, to use when hill-climbing a Claude-powered app through repeated edit-and-rerun rounds. Given a choice, take the one with the most signal per token, judged on three properties. First, the mechanism you're tuning really drives the score, which you test by disabling it and re-running. Second, run-to-run variance stays low at small rep counts, so a win stands out from noise. Third, the mechanism is inspectable: you can see why a variant won, for example in a tool-call trace or an artifact it wrote and reused.